**Disabling `WebFetch` or `Bash` in open Cowork and Chat conversations**

Open Cowork and Chat conversations came within reach of newly disabled tools in Claude Desktop v2.37337.1, released on 2026-10-13. This held for a `WebFetch` or bare `Bash` entry when device management added it. The same release issued a configuration warning for tool names written with hyphens or underscores. Both behaviors belong to the managed configuration key `disabledBuiltinTools`.